A comic-book reader app has a varied overnight to-do list for Claude. Cover images need descriptions. Reader chats with several back-and-forth turns need recaps. Plot timelines need careful reasoning, and some tasks carry their own standing instructions. The developer assumes that each kind needs its own bulk job.

One Message Batch can carry them all. In the Message Batches API, Claude Platform's way to process Messages requests asynchronously, every request in a batch is handled independently of its neighbors, so the requests do not have to resemble each other. The cover images go in as vision requests, the chats as multi-turn conversations, the timelines with extended thinking, and the standing instructions as system messages.

Almost anything valid for the Messages API can join the mix. A few parameters, such as `stream: true` and `speed`, are not supported in batch requests and return a validation error.